**Q: I'm new to MCP. My server has some files and a database schema that I'd like the model to know about. Is there a standard way to hand that over?**

Yes. The Model Context Protocol (MCP) calls this feature resources. A resource is data that a server shares to give a language model context, and files, database schemas and application-specific information are all typical examples. MCP standardizes how servers expose resources to clients, so you don't need to design your own scheme.

Under the 2026-07-28 specification, each resource is uniquely identified by a URI, as defined in RFC 3986. A Rust source file, for instance, could be exposed as `file:///project/src/main.rs`. Give each of your files and your schema its own URI, and clients can refer to each one by that identifier.